Marcus tutors maths students, and his business has just received a new tax number. His paid Claude account still holds the old one, and he wants to replace it before the next billing cycle.

A Tax or VAT (value-added tax) ID can be added or changed after signup in Claude's billing settings. The procedure is:

1. Log in to the Claude account.
2. Click the initials or name in the lower left corner and select "Settings" from the menu.
3. Go to Settings > Billing.
4. Click the "Update" button next to the payment method.
5. Find the Tax or VAT ID field in the payment update form.
6. Enter or modify the ID.
7. Save the changes.

The new number applies only to future billing cycles. Invoices that Marcus has already received for completed cycles cannot be updated retroactively.